`/clear` is generally the right choice over `/compact` when you start a new feature in Claude Code. It removes everything from the context, Claude's working memory, so the previous conversation cannot introduce bias into the new work. `/compact` would keep a summarized memory of what came before, which helps when continuing the same feature but is unwanted for a fresh one. Anything Claude should remember across sessions belongs in the CLAUDE.md file.